The skill `gsc-device-country-segments` comes with Google Search Console – Automations.app, a Claude marketplace plugin made up of read-only Search Console skills. It compares Search Console performance by device, country and locale. The plugin's listing names two errors that the comparison is meant to avoid: misreading traffic-mix shifts, and inferring language from country.